Observability becomes even more critical in multi-agent systems, says Anthropic's guide "Building Effective AI Agents." Traditional debugging approaches fail because agents make dynamic decisions and are non-deterministic between runs. The guide calls for tracing that captures agent decision patterns and interaction structures, not just individual agent behavior, so that root causes can be diagnosed when coordination fails. Without visibility into how agents communicate, delegate tasks and synthesize results, it warns, debugging becomes nearly impossible when emergent behaviors arise.